An onboarding checklist gives a new hire access to institutional knowledge, a deck carries an idea or decision to a wider audience, and a spreadsheet lets scattered data points be read, compared and tracked together. Anthropic cited these three to show what it means by overwhelmingly connective work. The description applied to the categories holding roughly half of its May 2026 Claude Cowork sample: business process and operations, plus content creation and copywriting.